**Q: I was about to hand-roll a loop that scores my agent's report against a checklist and sends it back for another pass. Does Claude Managed Agents have something like that already?**

It does, under the name outcomes. An outcome in Claude Managed Agents (beta) gives you a rubric-graded iterate loop, where the rubric plays the role of your checklist.

Your client sends a `user.define_outcome` event to the session. A grader then evaluates the agent's work, and the evaluation is reported through events whose names follow the pattern `span.outcome_evaluation_*`. Watch the session's event stream for those events to follow the grading. Outcomes fall under the `managed-agents-2026-04-01` beta header, which the SDK sets automatically on `client.beta.sessions.*` calls.